**When `forceLoginOrgUUID` takes effect**

`forceLoginOrgUUID`, the Claude Desktop policy key that Team and Enterprise plan administrators use to require login to a specific organization or set of organizations, is read when the app launches. A change therefore calls for a restart: quit Claude Desktop, then reopen it. This holds whether the key was set in the Windows registry or in a macOS configuration profile for `com.anthropic.claudefordesktop`.